A procurement lead at a logistics firm has been asked to buy Webflow for the marketing department. The firm already has a commitment with Anthropic, and he wants to know whether the website platform has to be a wholly separate purchase.

Webflow is available to buy through the Claude Marketplace, where it is listed as an "Agentic Web Marketing Platform" powered by Claude. The listing states that an organization with an existing Anthropic commitment can apply that commitment to the purchase. The condition is that the commitment already exists, which is true of his firm. To begin, he can use the "Request to buy" option on Webflow's listing. The page also invites buyers to "Contact our team to find the right path for your organization."